Computer access is a Claude Enterprise setting that lets Claude use a member's computer in cloud runs of scheduled tasks and in chats on the web or in the mobile apps. With a customer-managed encryption key (CMEK), it is off and can't be turned on. The setting doesn't govern chats in Claude Desktop on that computer. Claude in Chrome, which lets Claude use a member's browser, has its own setting, reached from the Claude in Chrome item under **Organization settings** in claude.ai.